A tool name such as `M3_ARS200MI_SearchInvoices` or `M3_CPS100MI_SelTotalLoad` shows a pattern shared across one Claude marketplace plugin: each tool name starts with `M3_`. The same prefix appears on `M3_APS370MI_LstRecByPO`, `M3_APS450MI_CheckLineTol`, `M3_CMS055MI_LstByCustomer` and `M3_CMS975MI_Search`. All of these come from the tool list on the page for the Infor plugin, which brings Claude to Infor M3.